The normalization ladder of the Claude for Manufacturing `data-consolidate` skill splits its five rungs by risk. Rungs 1, 2 and 3 (whitespace, case and punctuation) are safe to propose as automatic. Rungs 4 (restore lost leading zeros) and 5 (strip revision suffix) change meaning and always carry their own proposal, because an assumed zero or a stripped revision can be wrong. Rung 4 matches `451` to `00451` only if a zero-padded variant exists on the other side, and Claude is told to test for it rather than pad blindly.